**Q: What is Claude supposed to do in the Common Room plugin when my prospecting request doesn't make clear whether I mean new companies or ones we already have?**

It is supposed to ask you. The Prospector usage guide in the plugin's prospect skill covers the case where a request is ambiguous and could apply to both object types: `ProspectorCompany` for net-new companies and `Organization` for accounts already in Common Room. In that case the guide tells Claude to ask: "Are you looking for net-new companies, or filtering accounts already in your workspace?" Your answer settles which type is queried. The choice matters because the two types have different fields and filter sets.